**`Speed`, `Display`, `Effort` and the other unprefixed beta types (Anthropic 13.1.0, C#)**

`Speed`, `Display` and `Effort` keep their plain names inside `Anthropic.Models.Beta.Messages`, the namespace that the Anthropic C# SDK uses for `client.Beta.Messages.*` calls to the Claude API. So do `MessageCreateParams`, `MessageCountTokensParams` and helper unions such as `Tool` and `ContentBlock`. One exception needs care: the blocks of a beta response are typed `BetaContentBlock`, even though `ContentBlock` appears in the unprefixed group. This inconsistent naming describes version 13.1.0 of the `Anthropic` package.

```csharp
using Anthropic.Models.Beta.Messages;

var betaParams = new MessageCreateParams   // the beta type, with no prefix
{
    Model = "claude-opus-5-6",
    MaxTokens = 16000,
    Messages = messages,
};
```